`OfType<TextBlock>()` is the LINQ filter that keeps only text blocks from a Claude API response in the C# SDK. It follows `Select(b => b.Value)`, which unwraps each entry of `response.Content` to its underlying block. Every `TextBlock` that remains holds its text in `.Text`. The file needs `using System.Linq;` for these calls.

```csharp
foreach (var text in response.Content.Select(b => b.Value).OfType<TextBlock>())
{
    Console.WriteLine(text.Text);
}
```